**The "Deck and facilitator guide" lesson and the workbook lesson**

"Deck and facilitator guide" is the lesson of the Claude Academy course "AI Fluency for pK-12: Train the Trainer" that holds two kit pieces together: the workshop deck and the facilitator guide. The third piece, the learner workbook for participating teachers, is kept separately. It appears in the last lesson of the course.